**Embedded examples pattern (plugin-dev command-development skill)**

Embedded examples is a pattern in the documentation-patterns reference of the command-development skill in Anthropic's plugin-dev plugin. It puts usage documentation inside the Claude Code slash command file, ahead of the implementation. A Basic Usage section comes first, then an Advanced Usage section that shows an option and what it adds, then numbered Use Cases. Each use case pairs an invocation with a one-line explanation.

```markdown
**Use Case 3: Comparison**
\`\`\`
/feature analyze src/ --compare baseline.json
\`\`\`
Compare current features against baseline.
```